**Q: I'm new to brand work. What goes under "Brand Personality" in the guidelines that the Brand Voice plugin generates?**

Three items. The guideline template in Tribe AI's Brand Voice plugin for Claude Cowork first asks for an archetype, a named character type that sums up the brand. Its sample is "The Expert Friend", described as technically deep but never condescending; that is only an example, and your brand's archetype is filled in from the analyzed materials. Next comes a field labeled "If our brand were a person", which holds a brief personality sketch. The last item is a list of the core values expressed in the brand's voice. All three sit after the "We Are / We Are Not" material and before the Messaging Framework.